Where did the references go? A developer at a language school sends grammar notes to `claude-opus-5-6` through the Claude API as `search_result` blocks (passages the app retrieved itself), with citations enabled on each block. The app prints the answer text, finds nothing to build source links from, and the developer starts writing a regular expression to match quoted sentences against the notes.

That workaround is unnecessary. In the Anthropic Go SDK, the cited text comes back on the `Citations` field of each `TextBlock` in the response. Code that prints only `Text` never reads it. Loop over `response.Content`, switch on the block type, and read both fields for every text block:

```go
for _, block := range response.Content {
    switch variant := block.AsAny().(type) {
    case anthropic.TextBlock:
        fmt.Println(variant.Text)
        fmt.Printf("%+v\n", variant.Citations)
    }
}
```